**The employment-legal setup wants to know if we're remote-first or office-based. What does that have to do with which laws apply?**

It bears on how stable your list of jurisdictions is. The cold-start-interview skill in the employment-legal plugin, from Anthropic's claude-for-legal repository, maps an employer's jurisdictional footprint, which is every state and country with employees. When no jurisdiction document is shared, "Remote-first or office-based?" is one of the questions it asks. The skill attaches its reason to the question: "Remote-first means the footprint keeps expanding without anyone telling you." In a remote-first workforce, new jurisdictions can join the map without the legal team hearing about them.